**Q: Our connector for the Claude directory includes an MCP App that embeds a website. I read that Community and Verified connectors work identically, so we're covered with a Community listing?**

That statement is true of the connector's tools, which run the same way under either label, but it doesn't extend to every MCP App feature. For a connector in the Claude directory, an MCP App's embedded websites and entry points are available only under a Verified listing. A Community listing, which is what a submission gets by default after Anthropic's automatic policy scan, doesn't include them. Verified review comes through escalation: Anthropic may escalate listings flagged as highly useful to Claude users, and that is assessed automatically.